Sid Bidasaria is credited as the author of a Claude Code plugin whose README lists version 1.0.1. That plugin guides users through building a feature in seven phases, from discovery to a final summary, using the `/feature-dev` command. It is the Feature Development Plugin, named feature-dev, and it is kept in the GitHub repository anthropics/claude-plugins-official.